Someone who wonders which subjects they keep bringing to Claude, or when they usually turn to it, can find the answer in the monthly recap. This Claude app feature also points out places where the person might try something new. It is meant to show usage patterns without passing judgment on them, which leaves any decision about changing habits to the user. Memory has to be on for it to show up, and it is limited to the Free, Pro, Max, and Ultra plans, with Team and Enterprise excluded.